Dwell time and coverage are the two metrics that Anthropic's "Zero Trust for AI Agents" guide says to instrument before anything else. Dwell time runs from the occurrence of an anomaly to human awareness of it. Coverage is the fraction of alerts that get investigated. The guide gives two reasons for putting them first: AI automation has the greatest leverage to move these two metrics, and they matter most when exploit windows shorten.